If an agent on the Claude API peaks at around 15K of context, one context-management edit will sit armed in every request without ever acting. The reason is a minimum trigger of 50K, well above that peak. Such a loop sees no cost reduction from turning the edit on, as the Claude Cookbook's claims-adjudication agent demonstrated on August 9, 2026, staying near $0.050 per task. The edit with this 50K trigger floor is compaction, a beta feature specified as `{"type": "compact_20260112"}`.